To run a conversation in TypeScript where later requests carry only the new messages, set the model, token limit and system prompt once and await one `send` call per user turn. This uses message threads (beta) on the Claude Messages API. In `@anthropic-ai/sdk` 1.2.0 and later, the helper object with the `send` method is produced by `client.beta.messages.thread`.

```typescript
import Anthropic from "@anthropic-ai/sdk";

const client = new Anthropic();
const tutor = client.beta.messages.thread({
  model: "claude-opus-5-6",
  max_tokens: 16000,
  system: "You are a geography tutor.",
});
await tutor.send({ role: "user", content: "Quiz me on rivers." });
const next = await tutor.send({ role: "user", content: "Give me a harder one." });
```